**Once I've sent something out for signature through Claude and SignNow, which tools can get information or files back?**

The SignNow MCP server, the connection between Claude and your SignNow account, includes four retrieval tools whose names start with `get_`: `get_invite_status`, `get_document_download_link`, `get_signing_link` and `get_document`. Going by their names, they cover the status of an invite, a link for downloading a document, a link for signing, and the document itself. The SignNow listing on the Claude marketplace says that Claude can track invite statuses and retrieve signed files, and you request either one by describing what you need in plain language.